**Keeping every beta flag in anthropic-sdk-ruby**

Three origins feed beta flags into a request made by the Anthropic Ruby SDK: OAuth, generator-injected per-endpoint defaults, and the `betas:` param. None may be lost, which is why `anthropic-beta` alone is joined with commas instead of replaced. Hand-written code should name flags with the generated `AnthropicBeta::*` constants, which CLAUDE.md says age better than date literals. All other headers are deliberately replaced by the last value given, as a caller's `authorization`, a multipart `content-type` and signed headers require. This behavior belongs to `Util.normalized_headers`.